**With a legacy eval it's all or nothing, isn't it? Either I trust it or I bin it.**

There are three outcomes for an existing Claude app eval, and none of them is the bin. The decision rests on an audit of its cases, runner and grader, together with the app owner's opinion.

- **Audit and owner both trust it:** use it as the starting point and reuse its grading.
- **It is trusted only partly,** with fine inputs and unreliable grading: keep the inputs and rebuild the grading.
- **It is not trusted:** treat it as one source of inputs among several, alongside logs, bug reports, hand-written examples and synthesized cases.

Full reuse needs both approvals, so a clean audit without the owner's trust is not sufficient.